**Which Claude Haiku 5.5 migration mistake is hardest to catch in a vision app?**

A strong candidate is stale coordinate rescaling, because it fails silently. If your code converts point or bounding-box coordinates between image sizes, it has to use Claude Haiku 5.5's own long-edge and visual-token limits. With other limits, the coordinates can come out wrong and no error is raised.

Claude Haiku 5.5 uses the high-resolution image tier, which downscales images above 2,576 pixels on the long edge or 4,784 visual tokens. Claude Haiku 4.5 and earlier Haiku models use the standard tier, with limits of 1,568 pixels on the long edge or 1,568 visual tokens. Find those older constants in your rescaling function and make them depend on the model in use.